# Glossary: network safeguards for sandboxes in self-hosted Claude Managed Agents

These terms apply to self-hosted Claude Managed Agents installed on Kubernetes with the Helm charts.

**Sandbox pod.** The pod given to each session. Its `worker` container runs the agent's shell and file tools.

**Egress mode.** The `egress.mode` value in `cma-values.yaml`: `closed` (the default), `gateway` or `publicInternet`. It sets what sandboxes can reach.

**Startup checks.** Connection tests that a sandbox makes before it starts. If an address that should be blocked accepts a connection, the sandbox stays down. All three modes test the cluster's API Service and cloud metadata services.

**Internet probes.** Extra tests in `closed` and `gateway` modes against `1.1.1.1` and `2606:4700:4700::1111`, on TCP ports 53, 80 and 443. The DNS destinations tested in those modes use TCP port 53 alone.

**Cluster DNS test.** A probe of the servers named in the pod's `/etc/resolv.conf`. Only `closed` mode runs it; `gateway` mode does not.

**Refusal message.** The line `refusing to start: this pod can still reach`, followed by an address, which the `worker` container logs when a check fails. The usual remedies are to get policies enforced for that address's IP version (IPv6 counts), to exclude sandboxes from your own network policy or host firewall rule that opens it, or to switch off the node's DNS server.

**Ping leak.** Data sent out in pings when the network plugin lets them bypass network policies. It is possible in any mode.

**DNS leak.** Data sent out in lookups when a policy grants cluster DNS to all pods. In `closed` and `gateway` modes, exclude pods labeled `anthropic.com/role: sandbox` from that policy. Startup checks can overlook this access, so run the DNS checks in the release archive's documentation at install and after each policy change. Check both leaks before agents do real work.